**Q: I'm about to try /math-proof:siege for the first time. If I paste my problem in, does it get tidied up or rephrased before the run starts?**

No. The `/math-proof:siege` skill, part of the math-proof plugin for Claude Code, stores the problem unchanged. On a new run it creates the run directory DIR (by default `./math-proof-run`) and `DIR/judge/` with `mkdir -p`, then puts the problem at `DIR/problem.md`. Pasted text is written exactly as given, with nothing added, removed or reworded. A problem supplied as a file is copied byte for byte with `cp`. As the very next action, the skill has Claude read `DIR/problem.md` in full, because that text is pasted into every brief for the judge sub-agents and every prompt for the worker sub-agents.